**Custom headers and telemetry in self-hosted Claude Managed Agents 0.20.0**

Release 0.20.0 of self-hosted Claude Managed Agents handles three settings differently from 0.18.0. Two of the changes can stop the server from starting, and one sends an additional header to other services.

The first change concerns custom headers, which are named under `inference.headers`. In 0.20.0 the server reads each underscore in a name as a hyphen. It also refuses to start when a name is reserved or repeated. These rules interact: `x_api_key` is read as `x-api-key`, which is reserved, so that entry must be deleted. Two names that differ only by `_` and `-` become the same name, so only one of them may stay.

Trace export is the second change. When the server exports traces, 0.20.0 forwards a caller's `tracestate` header in addition to `traceparent`. An MCP server or model gateway that rejects headers it doesn't recognize needs `tracestate` added to what it allows.

The third change is log export, controlled by the environment variable `OTEL_LOGS_EXPORTER`. Release 0.18.0 ignores this variable, so a value may have been sitting in the environment with no effect. Release 0.20.0 acts on it. With the value `otlp`, the server log is sent to your OpenTelemetry collector, and lines in that log can identify people. Unset the variable unless exporting the server log is what you want. The server accepts three values, `otlp`, `console`, and `none`, and it doesn't start with any other.